**So a plain follow-up message gives `claude-opus-5-6` a completely clean token slate after it wraps up on budget, right?**

Partly right. Under the Claude API's task budgets beta (header `task-budgets-2026-03-13`), a budget covers one agentic turn. Any user message that carries no tool results starts a new turn with a fresh budget. A common case is a follow-up sent after Claude ended its turn because the budget ran out:

```json
{ "role": "user", "content": "Continue." }
```

The slate is not entirely clean, though. Today, the countdown still counts the history of earlier turns for as long as that history remains in the context, so the earlier messages still in your conversation count against the new turn's budget.